**`/web-setup` in Claude Code**

`/web-setup` connects your GitHub account for use with Claude Code cloud sessions. It does so with the credentials of your local `gh` CLI, so the connection is based on the GitHub login that `gh` holds on your machine. Like any Claude Code command, it is recognized only at the start of a message.

```
/web-setup
```